# A Claude Code Session in Sequence: What Loads, and What Survives Compaction

Anthropic's June 18, 2026 guidance on steering Claude Code describes when each kind of instruction enters context. This timeline follows one long session.

**Session start.** The root CLAUDE.md, a markdown file at the root of the project, is read once and cached for the session. It may come from a shared repository, from a local copy holding personal project preferences, or both. Its context cost is high, since each line costs tokens whether relevant or not. Unscoped rules, which are markdown files in `.claude/rules/` with no path restriction, load now too and can waste tokens on unrelated tasks. Skills, which are folders in `.claude/skills/` each containing a `SKILL.md` file, contribute only their name and description.

**During work.** When Claude reads a file under `app/api`, the subdirectory file `app/api/CLAUDE.md` loads on demand at low context cost. A skill's full body loads once it is invoked by slash command or by auto-matching the task. Hooks fire on lifecycle events; their configuration lives outside the main context, although some output, such as blocking errors, may return.

**Compaction.** When Claude Code compacts the conversation, the methods diverge:

- The root CLAUDE.md cache is cleared and the file is re-read.
- Unscoped rules are re-injected.
- Invoked skills are re-injected up to a token budget shared among all of them, and the oldest are dropped first.
- Hooks bypass compaction entirely, and a hook on PreCompact can back up chat history.

**After compaction.** The contents of `app/api/CLAUDE.md` are gone until that subdirectory is touched again.